Kenji reconciles his company's inference bill each month. Comparing it with the token totals on the Claude Desktop **Desktop usage** page (Desktop 3P deployments, Enterprise Admin Console), he sees the provider charging for more tokens than the page shows and suspects a counting bug.

One reason for such a gap is deliberate: the page's token totals leave out cached tokens, and the provider bills for those too. To see them, Kenji clicks **Export**. The CSV file lists input, output, and cached tokens, plus any estimated cost, for each member who matches the **Team** table's current search. Narrowing the search first limits the file to those members. Since the page's counts are approximate, the export is a guide for reconciliation and may not match the invoice exactly.